**Last month's test sessions still have transcripts**

Question: Cleaning up after a prototype on Claude Managed Agents, and old transcripts are still there. I assumed they'd expire. Also, which routes does the data-handling status cover?

Answer: That is expected. A Managed Agents session is a stateful resource, and its transcript persists until you delete it, so removal is up to you.

The data-handling status for Managed Agents (beta) applies to these endpoints:

- `/v1/agents`
- `/v1/sessions`
- `/v1/environments`

For all three, Managed Agents is not eligible for HIPAA. It is also not eligible for zero data retention (ZDR), apart from self-hosted Managed Agents under Legacy ZDR.